A second-grade teacher has been experimenting with AI tools for lesson planning and wants structured training aimed at schools rather than at software engineers. She also wants some way to check, at the end, that the material actually stuck. Claude Academy offers a course that fits this goal: AI Fluency for pK–12 Educators. The course closes with a final assessment called the Course Quiz, so she works through the course and then takes that quiz as its last step. The Course Quiz has 8 questions and revisits the course's themes, including what AI Fluency means, where generative AI falls short, and how to protect student data when using AI tools.